A request-level `"cache_control"` field hands placement of the prompt caching marker to the Claude Messages API. Written at the top level of the JSON body, as a sibling of `model`, `max_tokens` and `messages`, it makes the API auto-place the marker on the last cacheable block. The developer does not pick a block.

```json
{
  "model": "claude-opus-5-6",
  "max_tokens": 16000,
  "cache_control": {"type": "ephemeral"},
  "system": [{"type": "text", "text": "<large shared prompt...>"}],
  "messages": [{"role": "user", "content": "List the open questions"}]
}
```